During a staff meeting, a school principal flips quickly between grade levels on an attendance dashboard. He wants each chart to jump straight to the new figures so that nobody waits for bars to slide into place after every click.

The `updateChart` function in the build-dashboard skill, which belongs to the data plugin of Anthropic's anthropics/knowledge-work-plugins repository, is written that way. It runs when a filter changes, puts the new labels and values into an existing Chart.js chart, and ends by redrawing with the argument `'none'`:

```javascript
chart.update('none'); // 'none' disables animation for instant update
```

In Chart.js, the `'none'` mode turns animation off, which makes the update instant. For the principal's dashboard, this call belongs as the last line of `updateChart(chart, newLabels, newData)`, after the labels and dataset values have been replaced.